# Interim and final captions compared

Live transcription in the Zoom Video SDK for Web delivers text through the `caption-message` event, and the payload's `done` flag separates interim results, which are still updating, from final ones. The React `LiveTranscription` example in the partner-built Zoom plugin (anthropics/knowledge-work-plugins) treats the two kinds differently at several points.

| | Interim caption | Final caption |
|---|---|---|
| Payload flag | `done` is false | `done` is true |
| Interim Map | Entry is set under its key | The key is deleted |
| `transcriptions` state | Copied with `setTranscriptions(prev => [...prev])` to force a re-render | New entry is appended |
| `isFinal` value | `false` | `true` |
| CSS class | `interim` | `final` |
| Look | Gray (`#888`) italics | No such rule |

The class comes from this expression, and the gray italic rule sits in the component's `<style jsx>` block:

```typescript
className={`transcription-entry ${entry.isFinal ? 'final' : 'interim'}`}
```

```css
.transcription-entry.interim {
  color: #888;
  font-style: italic;
}
```

Much else is shared. Both kinds use the `TranscriptionEntry` interface, whose fields are `displayName: string`, `text: string`, `timestamp: number`, `isFinal: boolean` and `source: string`. Both are drawn the same way, with the speaker's display name in bold ahead of the caption text.

Scrolling is shared as well. The caption container is held in a `useRef<HTMLDivElement>`, and an effect whose dependency array is `[transcriptions]` sets `containerRef.current.scrollTop = containerRef.current.scrollHeight`. Either branch of the handler gives `transcriptions` a new array, so interim updates and final captions both move the panel to the bottom.